**Q: What's the shortest TypeScript that opens a session with the Claude Agent SDK's V2 API and gets a reply? I just want something to start from.**

Three lines do it with the V2 Session API, the functions named `unstable_v2_*`:

```typescript
await using session = unstable_v2_createSession({ model: 'sonnet' });
await session.send('Hello!');
for await (const msg of session.stream()) { /* ... */ }
```

Line one creates the session and picks the model through the options object. Because it is declared with `await using`, the session closes automatically. Line two sends your message and is awaited before you read anything. Line three loops over the messages from `session.stream()`, and your handling of each `msg` replaces the placeholder comment in the loop body.